# Incident review: one city appeared twice in our Claude project tag values

**System.** An internal importer that adds values to the `office` tag key and tags projects through the Claude Admin API project tag endpoints (beta, header `ce-project-tags-2026-10-09`).

**What we saw.** The key's list showed `Montréal` twice, and three spreadsheet rows were not accepted.

**Cause of the duplicate.** One spreadsheet stored `é` as a single character, and another stored it as `e` plus a combining accent. The API compares values exactly, case included, and treats identical-looking text in two Unicode forms as two values. Names in `tags` follow the same exactness: `Office` does not match a tag key whose `key` is `office`.

**Cause of the rejected rows.** One value ended in a space, one held a tab, and one carried a zero-width space. A value must be 1–256 characters long. Spaces and commas inside it are fine, but leading or trailing whitespace, an `anthropic:` prefix in any case, tabs, line breaks, other control characters, and invisible characters (including the joiners inside combined emoji) are not.

**Tracing the changes.** The Compliance API Activity Feed gets one activity for each request that changes something. We found the duplicate under `claude_project_tag_key_values_updated` and the project assignments under `claude_project_tags_updated`. We read the affected projects directly as well, because a request that returns `503` yet makes its change might leave no activity.

**After the fix.** We moved the projects to a single form of the value, and reports still showed the old one that afternoon. That was expected: changes can need some hours to reach reports, later usage can meanwhile appear under the previous value or none, and reports usually correct themselves within 1 or 2 days.